Telling a "weak drug" from an "unlucky trial" is done with a heatmap of PTS (probability of success) across true-effect quintiles and control-rate quintiles, saved as `epistemic_decomposition.png`. Other questions have their own charts. Conditional success probability as the primary endpoint's true effect varies is `pos_sensitivity_curve.png`; the swing in PTS between each key parameter's 10th and 90th percentile, sorted, is `tornado.png`; PTS against a sample-size multiplier is `pts_vs_n.png`; and per-endpoint success and binding-constraint probabilities are `endpoint_binding.png`. All are specified by the `sim_finalize` prompt of the Clinical Trial Forecast skill in anthropics/life-sciences.